**No special volume or speed requirement: which model ID goes in the call?**

An ordinary request, such as asking Claude to explain a technical subject, is neither bulk production traffic nor a simple job where speed is critical. It therefore falls outside the cases suggested for `claude-sonnet-5-6` and `claude-haiku-5-5`, and takes the Claude API model recommended for most tasks, `claude-opus-5-6`. In Python:

```python
import anthropic

client = anthropic.Anthropic()
response = client.messages.create(
    model="claude-opus-5-6",
    max_tokens=16000,
    messages=[{"role": "user", "content": "Explain quantum computing"}]
)
```